The legal-clinic plugin's `status` skill, from Anthropic's anthropics/claude-for-legal repository, lists three things Claude should not include in a client-facing update. The first is legal analysis, with the remark that clients "don't need to know the IRAC." The second is weaknesses in the client's case, unless it is time for that conversation, which is a call for the supervising professor and not for a status update. The third is jargon.